TELUS chose Claude for two reasons given in Anthropic's customer story: seamless integration into existing workflows and strong instruction-following capabilities. Its developers could use Claude inside tools they already preferred, such as GitHub Copilot, Cline and VS Code. Justin Watts, Distinguished Engineer at TELUS, said: "Claude enhances these existing tools, making them more powerful without disrupting the creative process."